Setters and builders are how values are put together in the Claude API Rust SDK (beta). Every optional field has a setter that carries the field's own name, so the `system` field of a `MessageCreateParams` value called `params` is set like this:

```rust
let params = params.system("Be brief.");
```

A type with several required fields provides `builder()` and `build()`. Writing these types as struct literals fails to compile.